**Choosing how an OAuth client is known to the authorization server**

An authorization server has to know which client is asking for access to an MCP server. If the client was registered ahead of time, its credentials are passed with `--client-id` and `--client-secret`. When it is described by a Client ID Metadata Document, the URL is passed with `--client-metadata-url`. Dynamic client registration and an enterprise-managed identity provider (IdP) are the two remaining options. The MCP Inspector supports all four and uses the one that is configured.